A support engineer wants to gather every complaint about one workflow, contact imports, and separate the defects from the suggestions. He needs to know what labels the reports carry.

The `tres-request-skill-update` skill of the TRES Finance plugin for Claude Code defines them. When Claude submits feedback with the TRES MCP tool `save_ai_conversation_feedback`, the `tags` argument is an array with up to three parts. It always includes `"plugin-feedback"`. It adds the category tag, which is one of `"bug"`, `"feature"`, `"improvement"`, `"new-skill"`, `"mcp-issue"`, `"praise"` or `"general"`. It also adds the skill name if one applies.

A bug in the contact import skill would therefore be tagged:

```
["plugin-feedback", "bug", "tres-import-contacts"]
```

Feedback about the plugin overall has no skill name, so it carries the first two tags.